**Q: Getting a 400 from Claude Opus 5 with effort `max` and thinking turned off. Each setting works on its own. Why not together?**

That pairing isn't allowed. On Claude Opus 5, `thinking: {type: "disabled"}` is available only at effort `high` or lower; combining it with `xhigh` or `max` returns a 400.

You have two fixes. Lower the effort to `high` or below and keep thinking disabled, or keep `max` and let the model think. For the second option, either omit `thinking` or send `{type: "adaptive"}`. The two are equivalent, because thinking is on by default on Claude Opus 5. The full effort ladder through `max` is available with thinking on. Whichever you choose, Claude Opus 5 never returns raw thinking tokens.